**Q: First time setting up a Claude Code self-hosted runner on Linux. When do I enter the environment key, and will it show on screen?**

Run the setup command with no arguments:

```
claude self-hosted-runner setup
```

Claude Code 2.1.332 (November 25, 2026) changed this command so that it asks for the environment key in the terminal before Claude starts. It hides the key as you paste it, so don't expect to see the value appear. The change applied on macOS and Linux, and only when the command is run without arguments.